**Attempt count as a results column**

An attempt count is a number stored on every result row of an eval, stating how many tries the runner needed against the Claude API for that row. It has two uses. Retries can be excluded when latency is computed, so time lost to transient errors is not charged to the model. The comparison of "attempts run vs attempts scored" also becomes readable in the eval's own data, where otherwise it would show only on the bill.